Inside one conversation, a car dealership's service-advisor assistant changes its Claude API requests often. A router chooses the model for each question, top-level effort goes up for diagnostics, booking tools are added to `tools` once a repair is agreed, and `system` is rewritten with the customer's vehicle. The team wants shorter waits by uploading only what the customer just typed.

That is what a message thread does for calls after a conversation's first, but a thread holds part of the request fixed. Anything that alters a setting mid-conversation clashes with it: a model router, a top-level change of effort or thinking, or an edit to `system` or `tools`. All four of the assistant's habits fall in that list.

The team checks each one against the thread's field rules and unsupported features before adding the `thread` field.